Correlating one verdict request from Anthropic calls for a per-frame value, and the `webhook-id` header and the body's `request_id` field both supply the same one. Identifying the conversation takes a different value, which may be null, should be left unparsed, and in Claude Code's case is only a best-effort claim made by the client. That second value is `session_id`. Both fields belong to Inference hooks frames, which are available to Claude Enterprise organizations.